While defining types for a museum network's admin tool, Lena reuses one validator for every Claude organization ID. It insists on an `org_` prefix, because that is what she saw on activity records. The validator rejects the first settings response she feeds it.

The Compliance API's effective organization settings response, from `GET /v1/compliance/organizations/{org_uuid}/settings`, has four top-level fields: `type` (the value `effective_organization_settings`), `organization_id`, `settings`, and `api_keys`. With both arrays emptied for brevity, it looks like this:

```json
{
  "type": "effective_organization_settings",
  "organization_id": "91012d09-e48b-438e-a489-1bebfd8fa6f9",
  "settings": [],
  "api_keys": []
}
```

Here `organization_id` is the bare UUID, the same value as `uuid` in the organizations list. Activity Feed, chat, and project records use the same field name but carry the `org_`-prefixed form. Lena needs separate validation for the two forms, and she can match a settings response to its organization through `uuid`.